To find out which permissions belong to a particular role-based access control (RBAC) role, a Go developer queries GET /v1/organizations/rbac_roles/{rbac_role_id}/permissions. The Anthropic Go SDK wraps that endpoint in the `Permissions` sub-resource of `RBACRoles`, so the call is `client.Organization.RBACRoles.Permissions.List`. One role ID goes in, alongside an `anthropic.OrganizationRBACRolePermissionListParams` value, and the entries come back as `anthropic.RBACRolePermission` items inside a `*pagination.PageCursor`.

```go
var query anthropic.OrganizationRBACRolePermissionListParams
perms, err := client.Organization.RBACRoles.Permissions.List(ctx, rbacRoleID, query)
```